# Working groups and interest groups in the Model Context Protocol project

The Model Context Protocol (MCP) project organizes community work into two kinds of group, which differ in purpose, output, leadership, lifespan and authority.

An **interest group** identifies and discusses a problem. It produces problem statements, use cases and recommendations, and it supplies input to working groups and to Specification Enhancement Proposals (SEPs). Facilitators lead it, and it keeps going for as long as its topic stays relevant. Security is one such group.

A **working group** builds a concrete solution. Its output is SEPs, reference implementations, or stewardship of an endorsed project such as the Inspector, the Registry or an SDK. Leads run it, and it exists until its deliverables are complete. Transports is an example.

Decisions carry different weight in each. What a working group decides is binding within its scope, and it gets there in a fixed order: lazy consensus first (a proposal passes if nobody blocks it by a deadline), then a vote, then escalation. An interest group works by rough consensus, and its conclusions bind no one.

The two kinds usually act in sequence. The interest group frames the problem, and a working group solves it and sponsors any SEP that results. That working group may already exist, or the interest group may start a new one through the process for forming a group.

Both kinds follow one set of operating rules, adopted by SEP-2149. No group's charter can override those rules, and the way to change them is a Process SEP.